A Google Cloud connection in Claude Tag takes its name from the identity details entered in the **Connect a Google Cloud identity** dialog. If a service account is given, the connection is named after that service account. If none is given, it is named after the workload identity provider's ID, which is the last part of the provider's resource name. For a resource name ending in `/workloadIdentityPools/claude/providers/agents`, that ID is `agents`.